A developer building an inventory-reconciliation agent on Claude Managed Agents plans to write his own layer for reusing repeated context, and wants an on-versus-off test to justify the work.

He can skip the layer, because Claude Managed Agents applies prompt caching itself. The way Anthropic estimated its value was to price the same requests twice. For Claude Haiku 5.5 on 79 scripted tasks, the cost with every input token at the input price was 1.7 times the cached cost. That cached cost priced each session by itself, treating each request's prior prompt as a cache read and its new tokens as a 5-minute cache write. Output tokens were unchanged.

On the token counts as recorded, the factor was 1.9, since five attempts of each task ran side by side and read each other's cache entries. He can re-price his own recorded token counts the same way.